**Q: I'm writing types for the Claude API's IP allowlist feature. My understanding is that enforcement only has an enabled form and a disabled form, with nothing in between. Is that correct?**

That's correct. The Claude API's beta IP Allowlist reference gives the type `BetaIPAllowlistEnforcement` exactly two variants:

```
BetaIPAllowlistEnforcement = BetaIPAllowlistEnforcementEnabled or BetaIPAllowlistEnforcementDisabled
```

A value is either `BetaIPAllowlistEnforcementEnabled` or `BetaIPAllowlistEnforcementDisabled`, and no third variant is defined. To find out whether an organization's list is enforced, call `GET /v1/organizations/ip_allowlist`. Replacing the list with `POST /v1/organizations/ip_allowlist` does not turn enforcement on or off.